**`offline_access` as an alternative signal in SEP-2207**

`offline_access` is a scope that originated in OpenID Connect (OIDC) and lets a client explicitly request a refresh token. SEP-2207, a Model Context Protocol (MCP) proposal created 2026-02-04, allows it as an alternative signal because some Authorization Servers issue refresh tokens only when the scope is explicitly requested. These servers may be fully OIDC-compliant or may simply have adopted the convention. Supporting the pattern gives such deployments a compatible path, although requesting the scope does not guarantee a refresh token.